The Default Workspace of an Anthropic organization has a `wrkspc_...` ID, and that ID is the recommended way to select it in a Workload Identity Federation token exchange on Claude Platform. A shorthand exists that selects the same workspace and still works, but it is deprecated and should be replaced with the tagged ID. The shorthand is the literal string `default`, whether it appears in the `workspace_id` request field or in the `ANTHROPIC_WORKSPACE_ID` environment variable.